Caching, streaming and limits can all look harmless, yet on the Claude API no latency change is known to leave answers intact until the project's eval says so. A developer lacking an eval may still time a change and may still decide to ship it. What they hold is a direction, not a win, and anyone reading the diff, report or commit message needs to see that. `/claude-api latency-optimize` flags each of them with the words "quality not checked".